A finance systems engineer is checking the request that sets up recurring fixes for a wallet's ledger-versus-chain mismatch. He notices that the wallet's ID gets converted before it is sent and wants to know why.

The request is the TRES Finance `createReconciliationGapFillRule` mutation, which the `tres-recon-gaps` skill in the TRES Finance plugin for Claude Code uses to create an auto gap-fill rule:

```graphql
mutation CreateGapFillRule(
  $name: String!
  $assetId: String!
  $internalAccountId: Int!
  $interval: Interval!
  $startDate: Date!
  $endDate: Date!
) {
  createReconciliationGapFillRule(
    name: $name
    assetId: $assetId
    internalAccountId: $internalAccountId
    interval: $interval
    startDate: $startDate
    endDate: $endDate
  ) {
    success
    message
    ruleId
  }
}
```

The conversion exists because `internalAccountId` must be an `Int!`, so the skill passes `parseInt(belongsTo.id)`. All six arguments are required. Here `assetId` is a `String!`, the two dates are `Date!`, and `interval` is an enum whose values are `DAILY`, `WEEKLY` and `MONTHLY`. The mutation returns `success`, `message` and `ruleId`.